Claude Haiku 5.5 needs an edited configuration before the Promptfoo classification evaluation in Anthropic's claude-cookbooks repository can be re-run on it. The checked-in configuration is a recorded temperature sweep on `claude-haiku-4-5`, and the evaluation README states that current models reject a non-default `temperature`. Its instruction for Claude Haiku 5.5 is to drop the `temperature` lines and compare models instead.